Elena, a hardware engineer, feeds component datasheets to Claude Code by @-mentioning them, that is, typing `@` and the file's path in her prompt. The PDFs are large, and on her small laptop she saw session transcripts taking up more and more space, so she began rationing how many she mentioned.

Updating addresses this. Claude Code 2.1.299 (October 14, 2026) improved memory and disk use when PDFs are @-mentioned: their bytes are no longer kept in the session transcript.

Elena runs `claude --version` to see what she has installed. On 2.1.299 or later she can keep @-mentioning datasheets, and the transcript won't carry the bytes of each PDF. The improvement was specific to PDFs brought in with an @-mention.